**Granting or revoking access in Claude Code**

Writing "never run `rm`" in `CLAUDE.md` or in a prompt influences what Claude attempts, but it neither blocks the command nor alters any permission rule. The reason is that enforcement belongs to Claude Code itself, separate from the model. For an actual change in access, define a rule such as the deny rule `Bash(rm *)`, manage rules through `/permissions`, choose a permission mode, or use a PreToolUse hook.